**How to build and publish a Claude plugin, step by step**

A plugin packages your product or workflow for use inside Claude. The work runs in seven steps, in this order.

1. **Lay out the plugin.** Create the folder and the manifest, and reference any MCP server the plugin uses. Chat, Cowork, and Claude Code each load different parts of a plugin, so review feature support across platforms now, while the design is still open.
2. **Write the skills.** These `SKILL.md` files teach Claude your workflows.
3. **Build the MCP server**, if the plugin needs to reach your product or data. Implement the server, get authentication right for Claude's clients, and test it against Claude. A server that runs locally can also be packaged as a desktop extension.
4. **Add interactive UI** with MCP Apps if you want the server to show interactive components in the conversation. This step is optional.
5. **Test the plugin in Claude** before publishing, covering claude.ai, Cowork, and Claude Code. To test the MCP server, add it as a custom connector.
6. **Publish.** Submit the plugin to Anthropic's directory, the catalog of plugins and connectors at claude.ai/directory, and maintain the listing afterward. Submit the MCP server as a connector as well. That second submission applies even when the plugin already references the server.
7. **Measure.** Once people have the plugin, find out whether they use it.

A plugin that needs neither product nor data access and has no UI skips steps 3 and 4 and moves from writing skills straight to testing.